The first test of a pharmacy-locator chatbot on Lambda never reaches Claude. Its log shows `OutboundWebIdentityFederationDisabledException`, and the developer has spent an hour editing the function's IAM policy with no change.

The cause is an account setting. Workload Identity Federation to the Claude API through AWS STS begins with a call to `GetWebIdentityToken`, which returns an AWS-signed OIDC token for the caller's IAM identity. That call depends on **Outbound web identity federation**, an account-level flag that is off by default. While the flag is off, calls to `GetWebIdentityToken` fail with this exception.

To fix it, open **IAM** in the AWS console, select **Account settings**, and enable **Outbound web identity federation**. The function's role still needs its own permission for `sts:GetWebIdentityToken`, which is a separate step.